**Measured ratio versus removal effect**

A measured ratio and a removal effect are the two ways to express what a kept latency change contributes to a Claude API result. The measured ratio applies where each change was measured alone, and it is labeled as having been measured that way. The removal effect applies after a search over configurations: it is how the result moves when that one change is taken out and the rest stay. No billed run is made merely to fill in these figures.